A streaming writing assistant caps replies at 1,000 tokens to fit a side panel, but after a mid-reply switch to a backup model the text overflows. The developer also assumed that the second backup would reuse options set on the first.

Under server-side fallback (beta on the Claude API, header `server-side-fallback-2026-07-01`), each try on a model is an attempt. An attempt is built from the original request plus that model's own entry in the `fallbacks` list, and nothing passes from one attempt to another. Options for the second backup must go on its entry or come from the request. Fields such as `messages`, `system`, `tools` and `tool_choice` reach every attempt unchanged.

`max_tokens` bounds only the output of its own attempt. A stream spanning two attempts can total more than 1,000 tokens, so the panel needs to handle the extra text.